A florist's ordering assistant was set up in a hurry, and the developer now plans to go through every Terraform file adding safeguards against accidental removal. Much of that work is already done. In the Anthropic Terraform provider, resources such as `anthropic_workspace`, `anthropic_service_account`, `anthropic_federation_rule` and `anthropic_skill` have a `deletion_protection` argument. While it is on, the provider stops with an error instead of destroying or replacing the resource.

The argument defaults to `true`, so leaving it out keeps the resource protected. The same default covers a resource that she imported and one that an earlier provider build created. Her remaining task is smaller: check each resource's page on the Terraform Registry to see whether it has the argument, and search her files for places where someone turned it off.